A hotel operations supervisor has been told she will soon manage the department's budget, and she has never studied finance. She uses Claude at work and wants it to point her to proper learning material instead of a long list of links.

Learn with Coursera fits this need. It is a plugin listed in the Claude plugin marketplace on claude.com, and its listing describes it as an AI learning advisor that turns any learning goal into a personalized Coursera experience. It asks three quick diagnostic questions, searches Coursera's catalog, and delivers a matching resource.

One condition comes first: the plugin requires the Coursera connector to be enabled. The connector supplies the catalog tools used for catalog search and content delivery, so the supervisor needs both the plugin installed and the Coursera connector turned on.